**I figured the feedback part of Verity by Codacy summarizes my comments and sends them off whenever I complain about the tool. Is that how it works?**

That is mistaken on both points. The `feedback` component of Verity by Codacy, a plugin listed in the Claude marketplace, sends the user's feedback about Verity to the Verity team verbatim, so your words go as you gave them and are not summarized. Its description also sets a condition on when it is used: "Use only when the user explicitly asks to send feedback." A passing complaint during a session doesn't meet that condition. You have to ask directly for the feedback to be sent.